**"No active alerts for [STATE]"**

The message "No active alerts for [STATE]", returned by the weather server from the Model Context Protocol (MCP) "Build an MCP server" tutorial, is not an error. It means that the state you asked about has no current weather alerts. If you want to see alert data while testing the `get_alerts` tool in Claude for Desktop, try a different state or check again during severe weather.